**`syncClaudeAiSkills`** is a Claude Code setting that governs whether skills from your Claude account sync into Claude Code. Set it to `false` in your Claude Code settings to stop the sync. The skills affected are those enabled in your Claude settings, including ones an owner provisioned for your organization, which otherwise load in Claude Code v2.1.273 or later when you sign in with the same Claude account.